A higher price does not always mean more recent knowledge in the Claude lineup. October 2026 is the reliable knowledge cutoff of Claude Sonnet 5.6 and Claude Opus 5.6, so their knowledge is most extensive and dependable through that month. A model that costs more than either of them stops earlier, with June 2026 serving as its reliable knowledge cutoff and its training data cutoff. That model is Claude Fable 5.2.